**Q: I wrote "never run this command" in `CLAUDE.md`. Does Claude Code actually block it now?**

It doesn't. `CLAUDE.md` and the topic files in `.claude/rules/` are guidance: Claude reads them, but Claude Code doesn't enforce them. Enforced behavior comes from `settings.json`, whose contents Claude Code applies directly, whether Claude follows them or not. Two mechanisms there do this job. Permissions control which commands and tools Claude can use. Hooks run your own scripts at specific points in a session. For a restriction on a command, use permissions in a settings file such as `.claude/settings.json`, and keep `CLAUDE.md` and rules for conventions and context.